**Q: I read Anthropic's "Building Effective Agents" post and want to see the ideas in code. Is there an official companion?**

Yes. The Building Effective Agents Cookbook is the reference implementation for that post, which was written by Erik Schluntz and Barry Zhang and is published at anthropic.com/research/building-effective-agents. You will find the cookbook in the `patterns/agents` directory of the `anthropics/claude-cookbooks` repository on GitHub. It contains example implementations of common agent workflows discussed in the post, and its README describes those implementations as minimal. The detailed examples are provided as Jupyter notebooks, which the README links under its "Getting Started" heading.